**540 KB: a minimum for Linux and macOS hosts used by Claude Desktop**

At least 540 KB is the value to verify on any Linux or macOS machine that users connect to from Claude Desktop version 18.57950.2 or a later release. The figure is the minimum stack limit for hosts of SSH remote sessions, the sessions in which Claude Desktop runs the Claude Code engine on a remote machine. A Linux or macOS host with a lower stack limit falls short of the host requirements for those versions.